**Q: I heard Claude Cowork can run the same job for me every week without my setting it up again. Did I understand that correctly?**

You did. With Claude Cowork, you set up a recurring task once, and Claude runs it on the schedule you choose. Anthropic gives three examples for people in higher education: a weekly digest of papers in your field, summaries compiled from your notes, and reminders drafted from your grant calendar. Anthropic sums up the arrangement this way: "You set the rules. Cowork follows them."